A Claude user on a Team or Enterprise plan learns that a colleague has shared a project with them through an email, which covers the new project and the user's permission level on it. To find and open that project afterward, the user goes to the Projects section, where it appears under the tab named "Shared with you."